**One prompt to optimize at moderation volume**

A team moderating large amounts of content with compiled rules has exactly one prompt worth optimizing for scale. Each submission costs one Claude call, which extracts its typed fields, and the verdict afterwards comes from an engine that makes no model calls. The other Claude stage, converting policy prose into rules, only needs to run again when the policy changes. That split between per-item field extraction and per-change policy compilation is how "Content policy enforcement with Claude" in the Claude Cookbook is structured.